**How much storage each Managed Agents session holds on a cluster**

Ten GiB per session is the default to plan around when self-hosting Claude Managed Agents on Kubernetes, and a session with no running pod still holds that storage. The purpose is continuity: an agent that wrote files in one turn has them again when a later message arrives. Deleting the volume, or uninstalling, does not remove the underlying disk or its files when the storage class uses the `Retain` reclaim policy. This per-session volume is the one behind `/workspace` in the sandbox.